**Questions and answers: Claude Enterprise chat features and Anthropic's BAA**

These answers apply to a Claude Enterprise organization whose Primary Owner has activated HIPAA compliance and accepted Anthropic's Business Associate Agreement (BAA). A standard Enterprise plan has no BAA coverage without that action.

**Which core chat features are eligible?**
Chat, Voice, Web search and Research are eligible under the BAA. File creation & code execution is eligible too, excluding network access and external sites.

**Are Projects covered everywhere they appear?**
No. Eligibility is limited to projects in chat. Projects in other products are not covered, even when members of the organization can access them.

**Does the BAA cover all Artifacts?**
It covers artifacts in chat only. A published artifact page is not covered, and neither is an artifact in Cowork (local mode) or Claude Code (local mode), even if it is accessible in the organization.

**What happens when chat connects to another service?**
MCPs/Connectors, Enterprise Search ("Ask Your Org") and Claude in Chrome involve third-party data flows, and Anthropic's BAA does not cover those flows.

**Are Skills eligible?**
Skills are available in Claude Enterprise, but they are not covered under the BAA.

**Do Claude Design, Claude Slides and Claude Docs count as chat features?**
They are separate beta features, and none of the three is covered under the BAA.